**My saved Claude recap from before November 24 shows chats but no sessions at all. Fix?**

Regenerate it. A Claude monthly recap that was saved before November 24 doesn't include sessions until you regenerate it. On the web or Claude Desktop, open **Settings > Wellbeing** and select "View" under **Reflect** (or go to **Settings > Reflect** in the older Settings layout), choose the range in the dropdown, and click the refresh icon next to it. The regenerated recap reads sessions and tasks that run in the cloud; Claude Code or Cowork work that runs only on your computer still isn't included.